"Which testing framework do I install?" asks a new hire assigned to measure a museum's Claude-powered audio-guide script writer. The repository already checks everything with pytest, and she assumes that grading model output calls for separate tooling.

It does not. An eval runner for a Claude API app loads inputs, runs the app on each, grades the outputs, writes per-case results and prints a summary. It should stay simple and follow the idiom that the codebase already uses. In this repository, where everything is pytest, the runner is written as a pytest test. Had the project kept a `scripts/` directory full of Click CLIs, the right choice would have been one more Click CLI in that directory. The runner's exact shape matters much less than whether the team agrees that the inputs and the grades are the right ones.